**Question:** Our users ask things like "what's on near me this weekend," and we know roughly where they live. How do I pass that to web search in the Claude Messages API? Can I write the country out as "Canada"?

**Answer:** Use the optional `user_location` object on the `web_search_20250305` tool, which describes the user's location to provide more relevant search results. The country can't be spelled out: `country` is a two-letter ISO country code of exactly 2 characters, so Canada is `"CA"`. The object has `type: "approximate"`, and its `city`, `region`, `timezone` and `country` fields are all optional. Values for `city`, `region` and `timezone` run from 1 to 255 characters, and `timezone` is an IANA timezone.

```json
{
  "type": "web_search_20250305",
  "name": "web_search",
  "user_location": {
    "type": "approximate",
    "city": "Toronto",
    "region": "Ontario",
    "country": "CA",
    "timezone": "America/Toronto"
  }
}
```